Two months after launch, a research librarian at a legislative office tells her administrator that the spending limit set for her in Claude for Government feels too low for session season. The administrator finished setup long ago and now clicks around the tenant admin pages looking for the setting he once saw in the wizard. What he wants are seat tiers, which set each person's spend limits. To see or change seat tiers after setup, he switches views:

1. Select **Switch to org view** in the page footer.
2. Go to **People > Tiers**.

There he can see the seat tiers and change them. The detail that is easy to miss is the footer link, since the path begins by moving from the tenant view to the organization view.